**`claude doctor` and concurrency variables**

`claude doctor`, Claude Code's diagnostic command, learned to name two more configuration mistakes in version 2.1.359 (January 5, 2027). It reports an invalid value of `CLAUDE_CODE_MAX_CONCURRENT_SUBAGENTS`, and likewise an invalid value of `CLAUDE_CODE_WORKFLOW_MAX_CONCURRENT_AGENTS`.

```
claude doctor
```